**`Ctrl+Enter` and `Ctrl+X Ctrl+S` in an open agent transcript**

`Ctrl+Enter` and `Ctrl+X Ctrl+S` send a message from an open fork or subagent transcript so the viewed agent reads it before the work it's waiting on finishes. They require Claude Code v2.1.286 or later. Any shell command or subagent the agent is waiting on that can move to the background moves there and keeps running. When the agent is writing a response, or waiting on work that can't move to the background, it keeps going and reads the message once that finishes.